Mei, a build engineer, has an LLM check running before tool calls in Claude Code. She wants to give the check more time, and she would rather Claude carry on after a rejection than have the turn end.

Her check is a prompt hook (`type: "prompt"`), which has three optional fields. `model` picks the model that does the evaluation and defaults to the one Claude Code uses for background functionality. `timeout` is measured in seconds and defaults to 30. `continueOnBlock` defaults to `false`; on the events it applies to, `true` feeds the reason from an `ok: false` response back to Claude and continues instead of ending the turn. `PreToolUse` is one of those events, so Mei sets two of the three:

```json
{
  "type": "prompt",
  "prompt": "Block commands that delete the build cache. $ARGUMENTS",
  "timeout": 60,
  "continueOnBlock": true
}
```